Every Monday, the developer behind a recipe-planning app opens the Claude Console, reads numbers off the Usage page (`platform.claude.com/spending/api-usage`) and the Cost page (`platform.claude.com/spending/cost`), and types them into a spreadsheet. She wants a script to do it.

Her company has a Claude Console organization, so the Usage and Cost API can supply similar data programmatically. It gives granular access to the organization's historical API usage and cost through two endpoints: `/v1/organizations/usage_report/messages` for usage and `/v1/organizations/cost_report` for cost. This cURL request, sent with an Admin API key, returns seven days of daily usage:

```bash
curl "https://api.anthropic.com/v1/organizations/usage_report/messages?\
starting_at=2025-01-08T00:00:00Z&\
ending_at=2025-01-15T00:00:00Z&\
bucket_width=1d" \
  -H "anthropic-version: 2026-10-21" \
  -H "x-api-key: $ANTHROPIC_ADMIN_KEY"
```

The Usage and Cost API is a legacy API. For a new integration, Anthropic recommends the Usage and Cost Analytics API, which is in beta.